The demand-intake skill of the litigation-legal plugin, part of Anthropic's claude-for-legal repository, applies when a user wants to prep a demand letter or run intake ahead of drafting. It also fits capturing context for a payment demand, a breach/cure notice, a cease-and-desist, an employment separation or a preservation demand. Its argument hint reads:

```
argument-hint: "[title] [--full]"
```